A research intern's first draft opens with "Strong revenue" and spends a paragraph on the company's history. Her supervisor points her to the writing style checklist in the earnings-analysis skill of Anthropic's anthropics/financial-services repository. Under clarity and directness, it says an earnings update should lead with numbers, giving "Revenue grew 15% to $1.2B" as the model and "Strong revenue" as what to avoid. It asks for "vs." rather than "versus" and for writing that is direct and concise throughout. The focus belongs on what is new, not on rehashing company basics, so the history paragraph goes. Vague language such as "strong performance" without quantification is also ruled out; the skill's tips note that "Strong" means nothing while a stated beat in dollars is clear.